# The built-in guard and mods in Claude Code

A mod in Claude Code is plugin code, loaded as a hooks module, that can add commands, draw things, or change behavior. Claude Code has a built-in guard that can refuse a mod, one of the mod's answers, or one of its calls. Some of the guard's messages name the option that an organization's administrator sets to change the rule.

**Refusing the mod.** The message `mods are limited to your organization's by policy (allowManagedModsOnly)` tells you that the organization allows only its own mods, so yours was refused. Claude Code writes it to the debug log, which you get by starting with `claude --debug`. A session that hot-reloads a plugin directory, such as an interactive one started with `--plugin-dir`, also shows it in the transcript.

**Refusing an answer.** A message containing `(allowModsToOverrideDenyRules)` names a decision that one of your hooks, for example `tool.check`, tried to loosen or reword. The named decision stands. The hook should hand back what `await next(e)` gives it, or a stricter decision. This message goes to both the transcript and the debug log, and in a `claude -p` run it goes to the debug log.

**Refusing a call after a failed check.** The guard can itself fail while it checks a call that a mod approved. It then refuses the call, and the reason Claude reads for the denial contains `the rules and hooks in your settings could not be checked for this call, so it is refused`.

The first two messages carry an administrator's option in parentheses, and the third names none.